**Q: Someone told me the Kepler plugin gives Claude just one tool, a research call. Is that all there is?**

That undercounts it. The Kepler plugin, which connects a Kepler account to Claude for sourced financial analysis and model building, provides nine tools according to its Claude marketplace listing:

```
cancel_run
continue_research
continue_waiting
get_run_result
get_workbook_data
is_run_done
list_recent_runs
lookup_company
run_financial_research
```

The research call you heard about may be `run_financial_research`, which is one of the nine. Four other names refer to runs: `cancel_run`, `get_run_result`, `is_run_done` and `list_recent_runs`. The remaining four are `continue_research`, `continue_waiting`, `get_workbook_data` and `lookup_company`.